**What can go wrong with the forced restart for installed updates?**

*Before I turn on `installedUpdateEnforcementEnabled` in Claude Desktop, any downsides? We rely on scheduled tasks.*

The main risk is that the app ends up closed. That key (since version 3.6556.1) restarts Claude Desktop to apply a version installed while it was open and auto-updates are blocked, and behavior varies by platform:

- On Windows, Claude may not reopen, and tasks belonging to other signed-in users may end.
- On macOS outside third-party deployments, Claude closes instead of restarting when the keychain is locked and the device is locked or idle.

Whenever Claude stays closed, scheduled tasks and background work stop until a user opens the app again.